**What comes back when Claude cites a block you supplied**

After Claude draws on a custom content document (one whose `source` type is `content`), each supporting reference identifies the document through `document_index` and `document_title`, locates the passage through `start_block_index` and `end_block_index`, and quotes it in `cited_text`. That quotation adds nothing to the output token count. Code that parses Claude API responses can spot these references by their `type` value, `content_block_location`:

```json
{
  "type": "content_block_location",
  "cited_text": "These are important findings.",
  "document_index": 2,
  "document_title": "Custom Content Document",
  "start_block_index": 0,
  "end_block_index": 1
}
```